**Q: What does `/compact` actually do, and how much room does it free?**

In Claude Code, `/compact` replaces the conversation so far with a structured summary. Most startup content, the material loaded before your first prompt, reloads automatically afterward.

```
/compact
```

The savings depend on the session. In Anthropic's illustrative example, 22,225 tokens were in use before the command and 10,195 after. The remaining total consisted of the startup content, a 1,725-token conversation summary, and the body of one invoked skill (`/commit-push`). Treat those numbers as a sample only, because real counts vary with your CLAUDE.md size, MCP servers and file lengths.